**Worked example: outbound calling for sites and common areas in Zoom Phone**

A developer is building a tool that manages Zoom Phone outbound calling for sites and for common areas, and wants to know which granular OAuth scopes it involves. The mapping comes from the granular scopes reference in the Zoom plugin for Claude (anthropics/knowledge-work-plugins), which lists the permission string for each Zoom API endpoint.

**Count the endpoints.** The reference lists six endpoints at each outbound calling level: getting countries and regions, updating countries or regions, and listing, adding, updating and deleting exception rules. The same six exist at the account and user levels, but this tool touches only two levels, which makes twelve endpoints.

**Collapse them into scopes.** Within a level, the six endpoints reduce to four scopes. The read scope is shared by getting countries and regions and listing exception rules. The update scope is shared by updating countries or regions and updating an exception rule. Adding an exception rule has the write scope, and deleting one has the delete scope.

**Write out the result.** With the `:admin` suffix, the twelve endpoints map to eight scopes:

```
phone:read:site_outbound_calling_rule:admin
phone:write:site_outbound_calling_rule:admin
phone:update:site_outbound_calling_rule:admin
phone:delete:site_outbound_calling_rule:admin
phone:read:common_area_outbound_calling_rule:admin
phone:write:common_area_outbound_calling_rule:admin
phone:update:common_area_outbound_calling_rule:admin
phone:delete:common_area_outbound_calling_rule:admin
```

Each of the eight is also listed with `:master` in place of `:admin`. If the tool only displayed settings, the two read scopes would correspond to all four of its endpoints, namely the countries and regions and the exception rule list at both levels.